A 404 from the Compliance API's Security posture endpoint can mean that someone switched off the organization's Security posture page in claude.ai. For as long as the page stays off, that status is what the endpoint gives the organization, and it lasts until the page is back on. The command that causes this is **Turn off Security Center**, found by opening the actions menu at the end of the header row.